A retailer's product-photo agent runs on Kubernetes, and a storage container with the right permissions is ready. The server still has to be told where it is.

For self-hosted Claude Managed Agents, the Files API (in preview) turns on once you name the file store under `server.config.files.store` in the server values file. The same edit adds 1 GiB of memory. Starting from the chart's default memory, an Azure Blob Storage setup reads:

```yaml
server:
  resources:
    requests: {memory: 2560Mi}
    limits: {memory: 7Gi}
  config:
    files:
      store:
        backend: azure
        azure: {account: acmecmafiles, container: files}
```

Azure takes an account and a container. On another cloud, replace the value of `store`:

- **Amazon S3:** `{backend: s3, s3: {bucket: <bucket>, region: <region>}}`
- **Google Cloud Storage:** `{backend: gcs, gcs: {bucket: <bucket>}}`

S3 needs a bucket and a region, while Google Cloud Storage needs only the bucket. The retailer then applies the change.